Suppose an agent ends each run by saving a Markdown summary, and after a switch to Claude Opus 5 that file has grown. The change fits the model: files that Claude Opus 5 writes to disk often exceed the length seen on earlier models, and this is a different matter from how long its conversational answers are. The remedy is a prompt line that ties document size to what the task needs, asks for the substance to be covered, and rules out padding such as filler sections, redundant summaries and boilerplate. Such a line is called explicit length calibration.